# How to delete a Managed Agents session with curl on the Claude API

These steps remove one session through the beta Delete Session endpoint at `api.anthropic.com`, using a shell and curl. The deletion is permanent, so confirm the ID before running the command.

**1. Set two environment variables.** `ANTHROPIC_API_KEY` holds your API key, and `SESSION_ID` holds the ID of the session you want to delete.

**2. Send the DELETE request.**

```bash
curl https://api.anthropic.com/v1/sessions/$SESSION_ID \
    -X DELETE \
    -H 'anthropic-version: 2026-10-21' \
    -H 'anthropic-beta: managed-agents-2026-04-01' \
    -H "Authorization: Bearer $ANTHROPIC_API_KEY"
```

The API key travels as a bearer token in the `Authorization` header. The other two headers carry the values that Anthropic's example requests for this endpoint use: `2026-10-21` for `anthropic-version` and `managed-agents-2026-04-01` for `anthropic-beta`. The two dates differ, so take care not to swap them when typing the command by hand.

**3. Check the response.** Success is HTTP status 200 with a JSON body of this form:

```json
{
  "id": "sesn_011CZkZAtmR3yMPDzynEDxu7",
  "session_id": "sesn_011CZkZAtmR3yMPDzynEDxu7",
  "type": "session_deleted"
}
```

**4. Take the ID from the right field.** Both `id` and `session_id` show the same value in this body, but they do not have the same standing. The `id` field is deprecated. If your script prints or stores which session it removed, have it read `session_id`, the field that holds the ID of the deleted session.